The manager of a library's help desk plans a chatbot for visitors and also wants AI help with internal writing. He assumes these are two unrelated projects and wonders where each should begin.

David-Alexandre Jost of the Epilepsy Foundation described one shared starting point. Jost, the nonprofit's Chief Technology and Innovations Officer, told Anthropic that everything the Foundation has built with Claude starts from content and context it trusts. He applied this to the whole range, from Sage, the Foundation's public AI epilepsy assistant, to the way he writes a grant.

For Sage, the trusted material is the Foundation's medically reviewed content. For his grant writing, it was the context Claude had after about six months of daily use, including how he talks about the technical pieces and thinks about strategy. Jost argued that once this starting point is right, "the tools compound."